Choosing who opens a software vendor's link matters, because the person needs a work email sign-in on the company's own domain and must act for a company organization on the Claude API, since individual accounts are unable to apply. To request zero data retention or the beta Enterprise Frontier Safeguards in Anthropic's Verification Portal, that person also needs one particular role, both in the company's organization and in every organization already linked to it in the portal. The required role is Organization Admin.